**Which credential wins when both environment variables exist?**

*I assumed that setting `ANTHROPIC_AUTH_TOKEN` overrides my API key in the Python SDK. True for EFS storage setup?*

It's the other way around. With both variables set, the Anthropic Python SDK sends the API key, and the other Anthropic SDKs and the `ant` CLI behave the same way. Admin API requests for customer-owned storage, the Enterprise Frontier Safeguards (EFS, beta) feature that keeps Sealed Safety Data in your own bucket, need an access token with the `org:admin` scope. Set the token and remove the key:

```bash
export ANTHROPIC_AUTH_TOKEN="<org:admin access token>"
unset ANTHROPIC_API_KEY
```

The token's account must have the admin role. The token is short-lived, so get a new one after a 401 error.